**Q: Is Claude Fable 5 only for giant projects? Our pilot plan is twenty quick tickets, each taking a person about ten minutes.**

It isn't limited to giant projects, since Claude Fable 5 performs reliably on straightforward tasks too. The weakness is in the pilot design: testing Claude Fable 5 only on simpler workloads tends to undersell its capability range.

The model takes on problems that were too complex, too long-running, or too ambiguous for prior models. It is particularly effective at end-to-end work that would occupy a person for hours, days, or weeks. Teams that see the best outcomes give it their hardest unsolved problems, so add some of those to the pilot alongside the quick tickets.